**`from anthropic import beta_tool`: what the import provides**

`beta_tool` is a decorator in the Anthropic Python SDK. Applied to an ordinary function, it produces a runnable tool for the tool runner, `client.beta.messages.tool_runner()`, the beta helper that executes Claude's tool-use loop. The decorator derives the tool's input schema from the function's signature, so nobody writes a separate `input_schema` JSON object by hand.

```python
import json
from anthropic import beta_tool

@beta_tool
def list_calendar_events(date: str) -> str:
    """List all calendar events on a given date.

    Args:
        date: Date in YYYY-MM-DD format.
    """
    return json.dumps(
        {"events": [{"title": "Existing meeting", "start": "14:00", "end": "15:00"}]}
    )
```